**Handling a flagged message with no stored reply**

Not every flagged message in a Safety Case comes with a reply, so code that displays the exchange must allow for its absence. A read through the beta Safety Cases API signals that nothing was stored by setting `details.content.response` to `null`. The stored request sits beside it in `details.content.request`, under a content `type` such as `create_message`. One level up are `type` (for example `message`), `message_id`, `model`, and `content_unavailable_reason`, which together with `content` make up the `details` object of the `compliance_review_item`.